Four operations stop working for a Claude Enterprise organization whose customer-managed encryption key cannot be used: fetching the archive of a version's files, uploading a new plugin, uploading another version, and switching which version members are served. The Plugins API refuses each one with HTTP `400`, although these requests can also end in `503`. A client recognizes the key as the cause of the `400` from the `error_code`, which reads either `cmek_key_network_blocked` or `cmek_key_disabled`.